Newsletters, resource lists and lesson folders are recurring chores that Anthropic says teachers can hand to Claude. After a single setup, Claude takes care of the task on a schedule, which is meant to reduce the repetitive part of a teacher's workload. In Claude for Teachers, Anthropic's free offering for US K-12 educators, the tool for this is Claude Cowork.